In an embroidery shop, an agent loads stitch patterns into the machine's desktop software. Its developer has two questions while writing the click handler: must every action report success, and how can a click add a small note such as "Import dialog still loading"?

With the beta computer toolset in the Claude Python and TypeScript SDKs, the handler lives in the driver, the developer-supplied code that operates the desktop. Apart from `screenshot`, `zoom`, and `cursor_position`, every tool returns either nothing or a single line of text. Claude reads a short confirmation in both cases; for `left_click` it is `Clicked.` A handler that returns nothing therefore needs no success message of its own. When the handler does return a line, Claude reads the confirmation first and then that line, which arrives in a text block of its own. The note about the loading dialog fits there, kept to one line.